# How to restore Activity Feed access on the Claude Compliance API

Follow these steps when calls to `GET /v1/compliance/activities`, the Activity Feed endpoint, fail with a 401 or 403.

1. **Establish which keys you can create.** A standalone Claude Console organization, meaning one with no parent organization, has no way to create a Compliance Access Key (`sk-ant-api01-...`). Skip any fix that needs one. Its route to the feed is a Console Admin API key (`sk-ant-admin01-...`) created while the Compliance API was enabled.

2. **On a 401 reading `API key has been deactivated.`, find out whether the key was disabled or deleted.** A deleted key cannot be brought back, so create another. A disabled one can be re-enabled.

3. **Re-enable in the right place.** For a Console Admin API key, open the Admin keys page at `platform.claude.com/keys/admin-keys`. For a Compliance Access Key, go to claude.ai and choose **API** under **Organization settings**. Where the parent organization is enrolled in Centralized Management, a key that works across all organizations is re-enabled by a parent organization owner on the API keys page of admin.claude.com.

4. **On a 403 `permission_error`, check the scopes.** The endpoint accepts `read:compliance_activities` or `read:org_audit`. A typical message is:

```text
Missing required scopes. Got: ['read:compliance_user_data'] Needed one of: ['read:compliance_activities', 'read:org_audit']
```

5. **Identify the cause.** Commonly, a Compliance Access Key was created without `read:compliance_activities`, or a Console Admin API key was created while the Compliance API was not enabled.

6. **Replace the key.** Scopes on a Compliance Access Key cannot be edited afterward. Create a new key that includes `read:compliance_activities`, or switch to a Console Admin API key that carries it.